Tomás does design part-time for a skincare startup. The founder has asked for a new email layout that uses the company's fonts, styles and existing artwork, and Tomás does not want to rebuild the look from nothing.

The startup's Attentive account can be connected to Claude and other AI assistants through the Attentive MCP server. Its Claude marketplace listing names these email design features: creating and editing email templates, applying brand kit styles and fonts, and using existing brand assets.

Tomás can describe the template he wants in plain language, ask for the brand kit styles and fonts to be applied, and bring in assets the company already has. An older template can be edited as well. The server instructs the assistant to request his confirmation before creating or changing content, and available features depend on the account and its enabled capabilities.